**Worked example: one Claude Platform on AWS organization serving two AWS routes**

A scheduling startup sends some of its Claude traffic through Claude Platform on AWS and the rest through Amazon Bedrock. It wants user profiles, which let a request be attributed to the end customer behind it, and it would like to create them in one place.

The team chooses its existing organization on Claude Platform on AWS. Profile creation calls use that platform's base URL and authentication, so the first task is granting the user profile IAM actions to the principal that makes them. Requests sent to Claude Platform on AWS need no link, since the profiles belong to the same organization. They carry the ID in a header, which the SDK's user profile argument fills in:

```
anthropic-user-profile-id: uprof_011CZkZCu8hGbp5mYRQgUmz9
```

The Bedrock traffic can use this organization as well. Amazon Bedrock and Claude Models on Google Cloud (Google managed) both allow profiles to be created on Claude Platform on AWS in place of an organization on the Claude API. Bedrock differs in two ways: each AWS account that sends IDs has to be linked to the profile-creating organization, and the ID travels in the request body as `user_profile_id`.

The choice has a cost that the team writes down. On Claude Platform on AWS, a profile's enforcement fields don't always report restrictions and bans, so the team can't treat those fields as a complete record.

Should the startup later offer zero data retention (ZDR) to end customers on Claude Platform on AWS, the step there is accepting the **Platform Zero Data Retention terms** in the Verification Portal.